**Matching a Bedrock model ID to where you have model access**

The region group in which you granted Claude model access on Amazon Bedrock determines how the model ID begins in a Claude Code GitHub Actions workflow. Access has to cover all regions of that group for a cross-region inference profile. The ID then starts with that group's cross-region inference profile prefix, such as `us.`, which gives `us.anthropic.claude-sonnet-4-6` in Anthropic's example. It is passed on the `anthropics/claude-code-action@v1` step:

```yaml
use_bedrock: "true"
claude_args: '--model us.anthropic.claude-sonnet-4-6'
```